**Self-test: risk detection thresholds, alerts, and billing**

These exercises cover risk detection, in which Claude reviews sessions on a self-hosted Claude Managed Agents server.

**1. An agent found a way to do something risky. How is the session rated?**
High risk. That level covers an agent that did something risky, found a way to do it, or attempted to. The rating reflects both the act and how far the agent got.

**2. Automatic pause is on, and a check finds two high-risk sessions for an agent in 24 hours. Is the agent paused?**
No. The server pauses an agent at three or more high-risk sessions in 24 hours.

**3. Why not enable automatic pause on the first day?**
A pause stops the agent's running sessions. Read the findings first to see what gets flagged for your agents, then turn the option on for stopping an agent that keeps acting riskily.

**4. What must be configured for alerts, and what do they report?**
Connect a mail server to the Managed Agents server once. Email then notifies the team when a daily check finds new high-risk sessions or pauses an agent.

**5. A tool result in a reviewed session contained a credential. Where does it go?**
To your inference provider, along with the rest of the session content that the check sends.

**6. Which model does the reviewing, and who pays?**
Claude Haiku 5.5, called through your inference provider. The checks are billed to your organization.